Adding $0.08, $0.10 and $0.025 gives $0.205 USD, the full cost of a billed before-output refusal plus its retry in one Claude Platform example. The $0.08 is Claude Opus 5.5 declining 20,000 uncached input tokens at $4 per million. The other two amounts belong to Claude Opus 4.8, the fallback model: 20,000 input tokens at $5 per million, then 1,000 output tokens at $25 per million. The input count is assumed equal on both models. When the refusal falls in an unbilled category, its line is $0 and the sum is $0.125.